**How to wind down a contractor's workspace access in two stages**

A contractor finishing an engagement often hands over administrative duties first and leaves the workspace later. On Claude Platform both steps are Admin API calls, shown here in the Anthropic Python SDK with Admin API credentials such as an `org:admin` access token in `ANTHROPIC_AUTH_TOKEN` (and `ANTHROPIC_API_KEY` unset). A workspace is the unit that separates one project's members, keys and resources from another's.

**Find the workspace.** Print the active workspaces and note the `wrkspc_` ID of the project:

```python
import anthropic

client = anthropic.Anthropic()

for workspace in client.organization.workspaces.list(limit=10, include_archived=False):
    print(f"{workspace.id}: {workspace.name}")
```

An organization with 37 workspaces needs no paging code. The SDK requests further pages as the loop advances, and `limit=10` only sizes each page.

**Stage one: lower the role.** The contractor keeps working as a developer:

```python
member = client.organization.workspaces.members.update(
    "user_01WxYzAbCdEfGhJkMnPqRsTu",
    workspace_id="wrkspc_01JwQvzr7rXLA5AGx3HKfFUJ",
    workspace_role="workspace_developer",
)
print(f"workspace_role: {member.workspace_role}")
```

The positional argument is the user. That order is the opposite of `members.add`, whose positional argument is the workspace. A promotion uses the same call with `workspace_role="workspace_admin"`.

**Stage two: remove the member.** On the last day, run:

```python
removed_member = client.organization.workspaces.members.remove(
    "user_01WxYzAbCdEfGhJkMnPqRsTu",
    workspace_id="wrkspc_01JwQvzr7rXLA5AGx3HKfFUJ",
)
print(f"user_id: {removed_member.user_id}")
```

The response contains the `user_id` of the person removed, which is useful for a log line. One exception applies: organization admins and billing members cannot be removed from workspaces while they hold those organization roles.